When a host restarts or loses its stream mid-fix, the issue's Claude Managed Agents session is left with no driver. The `drive()` function recovers by replaying the event log and continuing, and the log shows "(picked back up)", which is the normal recovery path. Rerunning an issue is refused while the process is driving a session with the same `sentry_short_id` or once that session is terminated, with "already has a session" or "has ended". Waiting, or archiving through the Console or `ant beta:sessions archive --session-id ... < /dev/null`, frees the issue in the Sentry autofix quickstart.